**I just changed the scopes on my Zoom Phone app. I believe I have to authorize it again, and that the client secret should never go in front-end code. Right on both?**

Right on both counts. The Zoom Phone reference in the partner-built Zoom plugin for Claude includes the note "Re-authorize app after changing scopes", so editing the scopes should be followed by a fresh authorization of the app. It also says "Keep OAuth secrets server-side only." That covers a value such as `ZOOM_CLIENT_SECRET`, the required key used for OAuth token exchange, which belongs on your server and not in code that runs in the browser.